Claude Fable 5.2 (`claude-fable-5-2`) comes with three operational conditions. It has no Priority Tier. Structured outputs are not available for it in a CMEK organization. Its rate limit is its own, kept apart from the pool that Claude Fable 5.1 and Claude Fable 5 share. Claude Fable 5.1 lacks Priority Tier as well, so neither of the two latest Fable releases offers it.